Microsoft Purview sensitivity labels carried by a file at upload time can appear in the Claude Compliance API activity feed (`GET /v1/compliance/activities`). The answer takes the form Found, NotApplicable, Unreadable or NotChecked, and it lives in `purview_sensitivity_labels` on the `claude_file_uploaded` activity. Some records have no recorded answer, leaving the value null or missing. One possible cause is that Anthropic had not yet enabled the field for the organization at that time, but a missing value alone cannot establish that the field was disabled.